Naming only the extra file is a mistake when you prepare a terminal to roll back self-hosted Claude Managed Agents on Docker Compose, or to reapply its idle cleanup limit. The base `docker-compose.yml` belongs in the list too, and so does `docker-compose.override.yml` if you have one. All of them go in `COMPOSE_FILE`, for instance `export COMPOSE_FILE=docker-compose.yml:docker-compose.egress.yml`. This step applies to stacks that use extra Compose files.